**Q: Zoom plugin CSV export example: which endpoint, which params?**

In the usage reporting guide of the Zoom plugin for Claude (`anthropics/knowledge-work-plugins`), the function `exportMeetingsToCSV(fromDate, toDate, outputPath)` collects the meetings in a date range with a GET request to `https://api.zoom.us/v2/report/users/me/meetings`. It sends four query parameters: `from` and `to` for the range, `page_size` set to 300, and `next_page_token` for paging. Authentication is a Bearer access token in the `Authorization` header. The call uses `axios`:

```javascript
const response = await axios.get(
  'https://api.zoom.us/v2/report/users/me/meetings',
  {
    params: {
      from: fromDate,
      to: toDate,
      page_size: 300,
      next_page_token: nextPageToken
    },
    headers: { 'Authorization': `Bearer ${accessToken}` }
  }
);
```